A robotics startup's engineering manager keeps asking when the set of repositories Claude can use from Slack has changed. A developer answers by saving a copy of the lists each morning and comparing the copies by eye.

Claude Tag already records such changes. A Claude Tag Bundle gives Claude access to GitHub repositories wherever it is attached in Slack, through a write access list (`repositories`) and a read-only list (`read_only_repositories`). A change to a Bundle's repositories records an event in the Claude Tag Activity Feed, so the feed is the place to look for evidence of a change.

For the current state, the Claude Tag API returns both lists in one request, through `client.beta.organization.claude_tag.bundles.repositories.retrieve` in the Python SDK. That API is in beta and is available to Claude Enterprise organizations only.